The `/workspace` directory is temporary storage when self-hosted Claude Managed Agents runs release 0.16.x or earlier on Docker Compose. These releases leave session volumes unmounted, so anything that an agent newly creates in `/workspace` lasts only until that session's sandbox stops. Keep this in mind after you roll back to one of these releases, because new work saved there doesn't outlive the sandbox.